To Google, the Claude Console of Claude Models on Google Cloud (Anthropic managed) counts as a third-party app, so Google can block people before any consent screen appears. Blocked people stay locked out until the Google Workspace or Cloud Identity administrator allows the app, a step that might also be needed where Google services are restricted. Blocking can happen whenever one Google Admin console setting is something other than **Allow users to access any third-party apps**. That setting is **Unconfigured third-party apps**, found under **Security > Access and data control > API controls > Settings**.